**Q: I manage laptops for our engineering team. To have people authenticate to Claude Code through our identity provider, I have to write and ship an `apiKeyHelper` script, don't I?**

No, the script is not needed as of Claude Code 2.1.347, which added company sign-in through device management. You set two values in managed settings:

- `inferenceIdpOidc`
- `ANTHROPIC_BASE_URL`

With both in place, people sign in through your company's identity provider, and no `apiKeyHelper` script is involved. The location matters: the feature as added in 2.1.347 calls for these two values in managed settings, as part of device management.